**Q: For a quick test I figured I could give `srt-proxy` an empty host, like `--listen :PORT`, and it would just bind. True?**

Not by itself. `srt-proxy`, from Anthropic's Sandbox Runtime, offers `--listen <host:port>` for development and tests in place of `--listen-fd`, and it binds a loopback address: `127.0.0.0/8`, `[::1]` or `localhost`. Any other address, including an empty host (`:PORT`), is refused at start-up unless you also give `--listen-any-interface`.

Be careful with that second flag. The listener has no authentication, so with `--listen-any-interface` anything that can reach the port can use the proxy, and a warning on stderr says so. The flag has no effect on `--listen-fd`, because the host that launched the proxy owns that socket.